Argument order is easy to reverse when Python code drops a file from a Claude Managed Agents session (beta). Adding and listing take the session ID first, but deleting takes the resource ID first and the session ID by keyword:

```python
client.beta.sessions.resources.delete(resource.id, session_id=session.id)
```

TypeScript and Ruby use the same method name as Python. PHP calls it `$client->beta->sessions->resources->delete()`, Go and C# call it `client.Beta.Sessions.Resources.Delete()`, and Java and Rust call it `client.beta().sessions().resources().delete()`. The HTTP request behind each is `DELETE /v1/sessions/{session_id}/resources/{resource_id}`.